The definition of `run_tests` in Anthropic's async tool loop example for the Claude Messages API contains no async flag. Apart from a description that mentions the duration, it reads like any custom tool:

```python
{
    "name": "run_tests",
    "description": "Run the test suite of one package. A run takes minutes.",
    "input_schema": {
        "type": "object",
        "properties": {
            "package": {"type": "string", "description": "The name of the package"}
        },
        "required": ["package"],
    },
}
```

What makes the call asynchronous is the loop's own code, which starts the work in the background and replies with a `tool_result` whose `status` is `"running"`.